**Q: How long is a growth-pulse report supposed to be, and what order does it go in?**

It fits on one page. The growth-pulse skill, part of Anthropic's Small Business plugin in the GitHub repository anthropics/knowledge-work-plugins, has an output template that describes the report's shape in a single line: "One page. The story first, the numbers underneath, three actions at the end." An owner reading the report therefore meets the plain-language account of the period before any metric. The supporting figures sit below that account, and the recommended next steps come after the figures.